A command-line tool for teachers has Claude draft long lesson plans, and the terminal shows nothing until the whole plan is done. Its author wants to react to the response while it is still being produced.

The Anthropic TypeScript SDK can stream a response using Server-Sent Events (SSE), which deliver it as a sequence of events. Adding `stream: true` to the ordinary create call turns this on. The awaited result is then an async iterable, read with `for await`:

```typescript
const client = new Anthropic();

const stream = await client.messages.create({
  max_tokens: 1024,
  messages: [{ role: "user", content: "Draft a lesson plan on fractions." }],
  model: "claude-opus-5-6",
  stream: true
});
for await (const messageStreamEvent of stream) {
  console.log(messageStreamEvent.type);
}
```

Each pass through the loop handles one event. This version prints the `type` of every event, which shows the author what arrives before he writes the display code.